**`BetaRefusalFallbackMiddleware` across Python, TypeScript and Ruby**

Three Claude SDKs use nearly the same name for the beta middleware that retries refused requests on fallback models, with spelling that follows each language.

| SDK | Middleware | State | Passed with |
| --- | --- | --- | --- |
| Python | `BetaRefusalFallbackMiddleware` | `BetaFallbackState()` | `with state:` |
| TypeScript | `betaRefusalFallbackMiddleware()` | `new BetaFallbackState()` | `fallbackState` request option |
| Ruby | `Anthropic::BetaRefusalFallbackMiddleware` | `Anthropic::BetaFallbackState.new` | `request_options: {fallback_state: state}` |

TypeScript's name starts with a lowercase letter and is called as a function, while Ruby's sits under `Anthropic::`.